WG Members, the sustained contributors of a Model Context Protocol (MCP) working group or of an interest group that has adopted the tier, keep three details current in the group's member list: their name, their organization and their Discord handle. The status depends on staying active. A WG Member who does not participate for 3 consecutive months is moved to emeritus status, and may return by demonstrating renewed participation.